**Kubernetes rights to rule out with the self-hosted Agent Proxy**

The self-hosted Agent Proxy, a public beta proxy for Claude Code self-hosted runners, requires tight limits in any Kubernetes cluster that hosts the proxy, a runner, or the orchestrator. Identities available to sessions must not read Secrets, exec into pods, or create, change, or delete resources, and this holds in every namespace. Those identities must not hold cluster-wide roles either.